**The five problems listed in "Automatic context compaction"**

"Automatic context compaction", a Claude Cookbook tutorial published on November 24, 2025, names five problems of running an agentic workflow when the history is never compressed into a summary:

1. Linear token growth, as the whole history is resent with each tool use.
2. Context pollution, as results of earlier tasks stay in context.
3. Compounding costs.
4. Slower responses, because massive contexts take longer to process.
5. The risk of eventually hitting the 200k token context window.

The tutorial demonstrates them with a support-ticket agent on the Anthropic Python SDK tool runner.